**So the point of the Owkin connector is getting from raw data to patient stratification, and histopathology is where it starts. Correct?**

Correct, that is how the listing on the Claude marketplace frames it. The exact sentence reads: "Use this connector to bridge the gap between raw biological data and actionable patient stratification, starting with histopathology." Patient stratification means sorting patients into groups, and the listing presents it as the goal that the raw biological data should lead to. Histopathology is named as the starting point, which matches the agent that the Owkin connector currently powers: HistoPLUS, described by Owkin as transforming H&E slides from the TCGA database into granular, queryable insights.